**Decision guide: custom adapter, custom page, or neither for a hillclimb eval**

In the hillclimb eval tooling, an adapter reads run data into a state object (schema v2) and the report builder renders it as `report.html`. Developers who want something different usually face either an input problem or a display problem, and each has its own remedy.

**The data sits in `.claude/hillclimb/<flow>/` and the report answers the question.** Nothing needs to be written. The builder's `report.html` is the deliverable, and it is also the page on which the `build-eval` grading sign-off takes place.

**The data is stored some other way.** This calls for a custom adapter. It is a function that reads the existing data and hands back a dict conforming to the state schema, followed by a direct call to `render.render(state)`, for which `build-report.mjs` shows the one-liner. No interface beyond `adapter.load(path) -> dict` has to be satisfied, and the renderer is indifferent to where the state originated.

**The user asks for a view that `report.html` lacks.** A custom page fits here. With the lite report, examples are a chart, the diff shown on the page, or a dashboard. The page covers what was requested and links to `report.html` for everything else, so it supplements the report without replacing it. A user who already likes another viewer should keep using that one.

**The need is only to flag a doubtful variant or show variation across repeats.** The rendering rules already handle both. A variant's `suspicious.note` produces a WARNING badge whose note appears on hover, and the variant remains in every table and chart. With `reps > 1`, binary metric cells give the pass rate over reps, for example `67% (2/3)`, and float metrics give `mean ± sd`.